A podcast network has moved its publishing code to a new repository, and Claude, which works alongside the producers in several Slack channels, still points at the old one. A developer wants to find every affected setup and fix them in one run.

That Slack teammate is Claude Tag, and its access comes in Bundles: named sets of access, such as connectors and repositories, for a channel or workspace. The Claude Tag API needs two Enterprise Admin API key scopes for this job. `read:claude_tag` reads Claude Tag's Slack settings and Bundles, which finds the stale entries. `write:claude_tag` changes a Bundle's repositories, as well as its instructions, plugins, credentials, and domains. It also attaches and detaches Bundles, changes settings, and sets up and removes channels.

The write scope doesn't cover read endpoints, so the key needs both.